"Who turned down my request?" a designer asks the help desk, and the technician on duty has no idea which colleague to point him to.

The technician can look it up with the Claude API's List Connector Request Requesters endpoint, `GET /v1/organizations/connector_requests/{directory_connector_id}/requesters`, narrowing by the designer's user ID in `actor_ids[]`. Each entry's `resolved_by` field shows who decided that request. When an organization member decided, the value has the same `user_actor` shape as `actor`, the field for the requester:

```json
"resolved_by": {
  "email_address": "email_address",
  "name": "name",
  "type": "user_actor",
  "user_id": "user_id"
}
```

A name is not guaranteed: `resolved_by` can instead identify an Admin API key by its ID, or be null.

Requests must carry `anthropic-beta: ce-connectors-2026-09-16`. The Connectors API is in beta for Claude Enterprise organizations only; Claude Platform (Claude Console) organizations and those with HIPAA readiness enabled are excluded.